**Skipping Relaunch to update on Windows**

**Relaunch to update** is the Claude Desktop sidebar item that switches a person to a newer installed version, and on Windows an ordinary restart doesn't reliably replace it. The item shows for `.msix` installs in third-party (3P) deployments that set `disableAutoUpdates` to stop automatic updates. After a newer version is installed while the app is open, quitting and reopening Claude Desktop without the click can start the earlier version again. Signing out of Windows and back in does move the person to the newer version.